**Q: Steps to move a Claude MCP connector request off `mcp-client-2025-04-04`?**

Besides switching the beta header to `mcp-client-2025-11-20`, you make two edits to the Messages API request body. First, delete `tool_configuration` from the `mcp_servers` entry so that it keeps `type`, `url`, `name` and `authorization_token`. Second, add an MCPToolset (the object that now holds tool settings) to `tools`, with `mcp_server_name` matching the server's `name`.

```json
{
  "mcp_servers": [
    {
      "type": "url",
      "url": "https://mcp.example.com/sse",
      "name": "example-mcp",
      "authorization_token": "YOUR_TOKEN"
    }
  ],
  "tools": [
    {"type": "mcp_toolset", "mcp_server_name": "example-mcp"}
  ]
}
```

This bare toolset enables all of the server's tools. If your old `tool_configuration` restricted them, carry that over with `default_config` and `configs` on the toolset. The MCP connector remains a beta feature after the migration.